**My OpenAI SDK request to Claude returned successfully, so every option I sent must have been honored. Fair assumption?**

It isn't. Anthropic's OpenAI SDK compatibility layer drops most unsupported fields without raising an error. `reasoning_effort` is ignored, and so is the `strict` parameter for function calling, which leaves tool use JSON with no guarantee of following your schema. A successful response tells you nothing about whether those settings took effect.

Some unsupported input does fail visibly. Audio and file inputs aren't supported, so a request that contains an `input_audio` or `file` content part returns a 400 error instead of being skipped.